Token bucket is the name of the algorithm behind rate limiting on the Claude API. Under it, an organization's capacity is replenished continuously until it reaches the maximum limit. Capacity is not reset at fixed intervals, so a per-minute rate limit should not be read as a counter that returns to full each time a new minute begins on the clock.